**Saved check failures are not the server's words**

Someone reading a saved replay report may see a preserved-thinking 400 with a block path, a fixed clause and a diagnostic about the first changed message. That text was assembled from the error's fixed form and is not a copy of the Claude API's response line. The behavior covers only the conversation check's own 400s, for instance from Claude Haiku 5.5 after an earlier turn was edited, and it belongs to the `--json` output of the first-party probe `drop_block_probe.py`.